**Q: What does incident response look like at the most mature level of an AI-native SDLC?**

Anthropic's article "The path to an AI-native SDLC" calls that level Run. In the Maintain stage of the software development lifecycle, Run lets Claude act on serious problems by opening a pull request for review or starting a pre-approved runbook. Claude Tag is the first to respond to incidents in Slack, and people guide it and authorize its actions. Incidents also feed back into testing: teams add an eval, a test case that defines a correct result, for each incident they fix and for each type of vulnerability they find.